No second schema is needed when a Compliance API integration on Claude Platform starts handling preservation records alongside access records. If your code already reads `anthropic_access` events, which Access Transparency writes for human views by Anthropic personnel, it can read preservation events too, because the fields match and only the type value changes. In the abbreviated example below, `accessed_at` holds the time of preservation:

```json
{
  "type": "cmek_preserve",
  "accessed_at": "2026-07-02T09:41:50.118764Z",
  "accessor_department": "Safeguards",
  "reason_code": "policy_violation_investigation"
}
```

The `type` value that identifies a preservation record is `cmek_preserve`.